Ten minutes before an interview, Devon, an engineering manager, wants a quick picture of the applicant: who they are, what has happened with their application so far, and whether there is an offer. His company keeps this in Workable, and he would rather ask his AI assistant than click through screens.

The Workable plugin on the Claude marketplace connects an assistant to Workable through the Workable MCP server, whose listed tools include six for retrieving candidate information. `get_candidates` and `get_candidate` cover candidates in the plural and the singular. `get_candidate_activities` and `get_candidate_activity` form the same kind of pair for a candidate's activity. `get_candidate_offer` concerns a candidate's offer, and `get_disqualification_reasons` concerns the reasons for disqualification. Going by their names, Devon's three questions correspond to `get_candidate`, `get_candidate_activities` and `get_candidate_offer`.